**Do work pollers inherit my client's auth headers?**

*We run environment workers in both Go and TypeScript. I expect them to reuse whatever credential headers I configure on the client. Correct?*

They don't. In the Anthropic TypeScript and Go SDKs for Claude API version `2026-10-21`, the environment work poller and the environment worker are given their own key, so certain client-level headers are left out of their own requests.

In TypeScript, the poller and worker leave out `X-Api-Key` and `Authorization` entries that you put in the client's `defaultHeaders`. In Go, `environments.WorkPoller` and `environments.EnvironmentWorker` leave out a hand-set `X-Api-Key`, such as one added with `option.WithHeader("X-Api-Key", apiKey)`.

This matters if you set `X-Api-Key` on the client for a proxy that reads that header, because the poller's and worker's requests won't carry your hand-set value.